An article drafted by Claude may still identify its author as an AI, contain emojis or include cringey writing. A developer can target all three problems with a follow-up request like this one:

```
Revise the article provided below. Follow these steps to rewrite the article: 1. Identify any location where the text identifies the author as an AI and remove them 2. Find and remove all emojis 3. Locate any cringey writing and replace it with text that would be written by a technical writer
```

Sent after the request that produced the draft, this text serves as the revision prompt in a two-step chaining workflow.